**What changes when the company being modeled is a manufacturer?**

Task 2 (Financial Modeling) of the initiating-coverage skill, in the equity-research plugin of Anthropic's anthropics/financial-services repository, names five special considerations for manufacturing/industrial companies. The first two are production capacity utilization and raw material costs and pricing. The third is a gross margin bridge, broken into volume, price, mix and cost. The list ends with CapEx-heavy models, where CapEx means capital expenditure, and working capital cycles.